Print statements have piled up around one function in a gym's class-scheduling assistant. The Go function calls Claude, something about the request is not working as the developer expects, and the hand-written logging has not explained why.

While debugging requests, the Anthropic Go SDK's request option `option.WithDebugLog(nil)` can be helpful. It lives in the `option` package, whose options can be supplied to the client or to an individual request, so the developer can attach it to the one suspicious call:

```go
message, err := client.Messages.New(
	context.TODO(),
	anthropic.MessageNewParams{
		MaxTokens: 1024,
		Messages: []anthropic.MessageParam{
			anthropic.NewUserMessage(anthropic.NewTextBlock("Which classes run on Monday?")),
		},
		Model: anthropic.ModelClaudeOpus5_6,
	},
	option.WithDebugLog(nil),
)
```

If the trouble is not limited to one call site, the same option can go into `anthropic.NewClient()` instead.